**Outlook read tools in the local Microsoft 365 connector**

`outlook_email_search`, `outlook_calendar_search`, `find_meeting_availability`, and `outlook_find_available_time` are the Outlook read tools that the local Microsoft 365 connector gives Claude in Claude Desktop. The first, `outlook_email_search`, searches Outlook mail. The second, `outlook_calendar_search`, searches calendar events. `find_meeting_availability` finds free meeting times, while `outlook_find_available_time` finds open time slots for a meeting between the user and specific participants.